The founder of a manufacturing company flips her forecast from an optimistic case to a cautious one before a board meeting. Half the lines move and half stay frozen, and no warning appears anywhere. She wants to understand why typed-in results cause this trouble.

The 3-statement-model skill, part of Anthropic's anthropics/financial-services repository, gives the reason behind its demand for formulas over hardcoded values. A model has to flex when scenarios toggle or assumptions change. Hardcodes, in the skill's words, "break every downstream integrity check silently."

That is why the skill requires Claude to write a formula such as `=D14*(1+Assumptions!$B$5)` in projection cells, so the cell follows the driver on the Assumptions tab. Typed numbers are permitted only for historical actuals and for the assumption drivers themselves.